**Exchanging an external OIDC identity for an Anthropic token**

An external OIDC (OpenID Connect) identity can obtain an OAuth access token from Anthropic through an authorization rule that checks match conditions and mints the token for a resolved target. Such a token covers one workspace only, and it has to be a workspace in which the rule is enabled. If several workspaces are enabled, the choice among them belongs to the caller and is made during the exchange. In the public beta Anthropic Terraform provider, the resource that declares this kind of rule is `anthropic_federation_rule`.